The configuration file of an open-source chat framework has grown a lookup table that maps each cloud to a different beta string for its refusal-retry plugin. The maintainer would like one constant in its place.

The plugin relies on fallback credit, the Messages API beta that lets a refused request be retried on another model without paying to cache the conversation twice. Two beta headers are accepted for it on every supported platform: `fallback-credit-2026-07-01` and `fallback-credit-2026-06-01`. That covers the Claude API, Claude Platform on AWS, Claude Models on Google Cloud (both Anthropic managed and Google managed), Microsoft Foundry, Amazon Bedrock and Amazon Bedrock (bedrock-runtime). Setting the constant to `fallback-credit-2026-07-01`, and sending it on the first request and the retry, removes the table. Supported models still differ by platform: Amazon Bedrock (bedrock-runtime), for example, offers the feature for Claude Fable 5.2, Claude Opus 5.6 and Claude Sonnet 5.6.